**Q: Finance flagged our Claude API bill, so I spent a week rewriting the system prompt in terse shorthand. Per-case cost on our eval barely moved. What did I miss?**

You shortened the prompt, but measured cost follows the actions a prompt triggers, not its length. Text that causes no extra work is nearly free once it is cached, so compressing it saves little.

Reread the prompt for wording that makes Claude do something redundant, such as repeating a lookup, deliberating a second time, or calling a tool the task doesn't need. On benchmark evals, "verify twice" added 48% to per-case cost. Deal with instructions like that first and trim words second. Confirm that caching works too (`cache_read_input_tokens` should be nonzero in responses), then measure each edit on your own eval.